**How `modernize-brief` ends**

The `modernize-brief` command in the code-modernization plugin finishes with a stop. It tells Claude to present a summary of the Modernization Brief, the phased plan it has just written, and then to "write nothing further until the user explicitly approves". Plan mode is to be used if the session supports it. The command calls this "the human control point" and states that "no objection" is not approval.